**Giving one Managed Agents agent every way to get help (Python)**

A lead agent in Claude Managed Agents doesn't have to choose between running dynamic workflows (background programs of many agents), delegating to subagents and asking an advisor model for guidance. All three fit side by side in one `multiagent` value of type `multiagent_20261001`. The Python example uses two previously created agents, `reader` and `research_agent`. This beta configuration isn't available on Amazon Bedrock.

```python
lead_agent = client.beta.agents.create(
    name="lead",
    model="claude-opus-5-6",
    tools=[{"type": "agent_toolset_20260401"}],
    multiagent={
        "type": "multiagent_20261001",
        "workflows": {
            "type": "enabled",
            "predefined_agents": [{"type": "agent", "id": reader.id}],
        },
        "subagents": {
            "type": "enabled",
            "predefined_agents": [{"type": "agent", "id": research_agent.id}],
        },
        "advisor": {"type": "enabled", "model": "claude-opus-5-6"},
    },
)
```